Richard Tasker, Director of Product Management at Otter, described the AI Meeting Assistant's changing role in Anthropic's case study on the company. "Otter is no longer just a transcriber," he said. He granted that serving as a system of record for conversations is great, and said the product is evolving into an assistant that helps people do their jobs better and get work done faster.